**`CultureInfo.InvariantCulture` in the `GetForecast` tool**

`CultureInfo.InvariantCulture` is the culture that the `GetForecast` tool passes to `string.Create` when it builds its request path. The tool belongs to the C# weather server in the Model Context Protocol (MCP) "Build an MCP server" tutorial, and it receives `latitude` and `longitude` as `double` values. The resulting string, `pointUrl`, is the first path that the tool fetches from the National Weather Service API.

```csharp
var pointUrl = string.Create(CultureInfo.InvariantCulture, $"/points/{latitude},{longitude}");
```

The file that holds the tools includes `using System.Globalization;` among its directives.